**Worked example: a US patent maintenance fee in the ip-legal register**

Suppose a granted US utility patent is tracked by `/ip-legal:portfolio`, a skill in the IP Counsel plugin (`ip-legal`) of Anthropic's claude-for-legal repository. The relevant part of its entry in the register, `portfolio.yaml`, follows this template:

```yaml
    expiration_date: "[YYYY-MM-DD]"            # 20 years from earliest non-provisional filing
    next_deadlines:
      - type: "3.5-year maintenance fee"
        due_date: "[YYYY-MM-DD]"
        grace_end: "[YYYY-MM-DD]"
        basis: "3.5 years from grant"
        action: "Pay maintenance fee (small/micro entity if applicable)"
        status: "upcoming"
    claims_count: 20
    entity_size: "large"                       # large / small / micro (drives USPTO fees)
```

The expiration date is counted 20 years from the earliest non-provisional filing, and `entity_size` drives the USPTO fees. The deadline item shows all six fields that such items carry. At initialisation, Claude stores just the closest two or three upcoming deadlines for an asset and leaves further-out ones to be computed on demand during reports. The list is refreshed on `--report` and `--audit`.

The fee's `status` takes one of six values as time passes:

1. With more than 90 days to go, it is `upcoming`.
2. Within 90 days of the due date and not yet filed, it is `due_soon`.
3. Past the primary due date but inside any grace window, it is `overdue`.
4. `grace` is the explicit flag for the grace period, which carries a surcharge.
5. Past grace with no action taken, it is `lapsed`, and the asset is effectively lost unless revivable.
6. Once the action is completed for this cycle, it is `filed`.

Computed dates are reference only and need confirming with the USPTO before payment.